**Do I need to write client code just to nudge a running agent?**

*A Claude Managed Agents session I started this morning seems to be waiting on a tool approval. Is there a quicker way in than building my own client?*

There is. The `ant` CLI (version 1.32.0 or later) can attach your terminal to a session that already exists:

```bash
ant beta:sessions connect sesn_011CZkZAtmR3yMPDzynEDxu7
```

On connecting, the command loads the transcript so far, then keeps following it live while the agent works. It isn't limited to watching. From the same view you can allow or deny a tool call that is waiting for approval, which covers your case. You can also send the agent a message or interrupt it.